`client.messages.batches.cancel(messageBatch.id)` is how the TypeScript SDK (`@anthropic-ai/sdk`) cancels a Message Batch, a group of Messages API requests that Claude's Message Batches API processes asynchronously. Its argument is the `id` from the object returned at batch creation. The call returns the batch, and on that returned object `processing_status` has the value `"canceling"`.

```typescript
const cancelled = await client.messages.batches.cancel(messageBatch.id);
console.log(`Status: ${cancelled.processing_status}`); // "canceling"
```